**Using the team's packaged skills from Slack**

A release engineer, Kofi, has skills for his project's routine work checked into the repository. Colleagues now ask Claude for changes from Slack, and he is about to copy the skills' contents into a pinned message so that Claude can see them.

Claude Tag, which works with GitHub repositories from Slack, makes the copy unnecessary. Skills in a repository's `.claude/skills/` folder load when Claude clones that repository, so Claude can use them in sessions that have the repository. A session starts with nothing checked out, so colleagues should name the repository in the first message, in a channel where an admin has granted it. Kofi should also know that anyone with write access to the repository can edit those skills, and the edits reach every session working there.